If a commerce flow must run verify, then credit check, then submit, the backend holds that flow's state and rejects any call that arrives out of sequence. Credentials likewise stay on the server: whether a service credential or a gateway-exchanged user token, the host looks it up from the session and the backend adds it to the call. Signing in after browsing as a guest begins a fresh session. These rules belong to the identity question of the `/scaffold-commerce-agent` command in anthropics/commerce-agents.